The Security Guidance plugin, listed in the Claude marketplace, alerts users about XSS (cross-site scripting) risks when code uses `innerHTML` or `dangerouslySetInnerHTML`. It also warns about GitHub Actions injection when workflow files are edited. Both appear in the plugin's listing as examples of warnings that a user might see while Claude edits files.